**Q: What test data does the Claude Cookbook RAG guide evaluate against? I assumed it was a log of real user questions.**

It's synthetic, not collected from users. The Claude Cookbook's retrieval augmented generation (RAG) guide, published July 2, 2024, evaluates its pipeline on a synthetically generated dataset of 100 samples. Every sample has three parts:

- a question
- the chunks of the Claude documentation that are relevant to it, which the retrieval system is expected to retrieve when the question is asked
- a correct answer

In the JSON, these are the `question`, `correct_chunks` and `correct_answer` fields. You can inspect the dataset by opening `evaluation/docs_evaluation_dataset.json`, or load it in Python as the guide does:

```python
import json

with open("evaluation/docs_evaluation_dataset.json") as f:
    eval_data = json.load(f)
```